**Who can audit Claude's Slack settings programmatically**

Only Claude Enterprise organizations can read Claude's Slack channel settings through an API. An Enterprise admin who wants to report on those settings from code works with an interface that is still in beta, identified by the header value `experimental-claude-tag-2026-10-21`. That value belongs to the Claude Tag API, which exposes Claude Tag channel settings, workspace settings and Bundle attachments.